# Troubleshooting: the workflow loop never returns (Claude Managed Agents)

**Applies to:** a Python or TypeScript client that reads the event stream of a Claude Managed Agents (beta) multiagent session and follows dynamic workflow runs, keeping a set of the IDs of runs that are still open.

**Symptom:** the client keeps waiting on the stream and never reaches its exit.

**Cause 1: a tool call is paused for confirmation.** A loop that answers only custom tool calls marked `allow` ignores calls that wait for a decision. Such calls come from the `always_ask` policy, or from `auto` when no determination was made, and they stay paused until the client answers. The fix is a branch covering three event types, `agent.tool_use`, `agent.mcp_tool_use` and `agent.custom_tool_use`, whenever `evaluated_permission` is `ask`. An unattended job should deny. Blanket approval is the wrong shortcut, since `always_ask` would then behave as always allow.

**Cause 2: the session went idle for a reason other than completion.** The loop is designed to keep waiting at every `session.status_idle` except `end_turn` with no run open. The `budget_reached` and `retries_exhausted` (the agent gave up on an error) stop reasons therefore need code that you write in the idle branch.

**Cause 3: a run ID was never removed.** Confirm that `workflow_run.status_ended` drops `event.workflow_run_id` from the set that `workflow_run.created` added it to. Removing the ID on `workflow_run.error` is not a valid fix, because a run is still open after that event.

**Cause 4: termination is unhandled.** A `session.status_terminated` event should end the loop immediately, even when the set still lists runs. In Python:

```python
case "session.status_terminated":
    break
```